A backend developer is planning an automated check for user posts and assumes that the text of each post is the only input needed. Her colleague asks whether a swear word should always lead to the same result, wherever it appears.

Under the sample Northwind Media policy in the content moderation recipe of Anthropic's claude-cookbooks repository, it does not. Some rules in this example policy depend on context as well as on the content itself:

```
1.2 Profanity is removed in news comments; in forums it is flagged for moderator review instead.

3.2 Links posted by new accounts are flagged for review before publication.
```

Clause 1.2 gives two outcomes for the same profanity, removal in news comments and moderator review in forums. Clause 3.2 applies when the poster's account is new. To enforce these clauses, her check would need to know where the post appears and whether the account is new.